# Troubleshooting: `AnthropicOkHttpClient` cannot be imported after adding the MCP add-on

**Situation.** A Gradle project wants the client-side MCP helpers of the Anthropic Java SDK, and its build script lists a single Anthropic dependency:

```kotlin
implementation("com.anthropic:anthropic-java-mcp:3.27.0")
```

The developer then cannot import `AnthropicOkHttpClient`.

**Check 1: is the core library declared?** `anthropic-java-mcp` is an add-on, meaning a separately shipped artifact that is meant to be installed alongside the main SDK. `AnthropicOkHttpClient` is provided by `com.anthropic:anthropic-java`, so that artifact needs its own line.

**Check 2: do the versions agree?** Core library and add-on must carry one version number. The corrected script reads:

```kotlin
implementation("com.anthropic:anthropic-java:3.27.0")
implementation("com.anthropic:anthropic-java-mcp:3.27.0")
```

Cloud platform integrations are add-ons too and follow both rules. To use one, put its artifact name where `anthropic-java-mcp` appears. A project that needs no add-on keeps only the first line.

**Check 3: is the package right?** The class sits in a different package from the `AnthropicClient` type it produces, and the extra `okhttp` segment is easy to drop. The usual set of imports for a Messages request is:

```java
import com.anthropic.client.AnthropicClient;
import com.anthropic.client.okhttp.AnthropicOkHttpClient;
import com.anthropic.models.messages.Message;
import com.anthropic.models.messages.MessageCreateParams;
import com.anthropic.models.messages.Model;
```

When upgrading later, change the version on both dependency lines in the same edit so that they continue to match.